Becoming "embedded infrastructure: a core part of how we operate, report, and serve our communities" is the role that one South Australian nonprofit's technology lead described as the future for Claude. The starting point was more limited work, in which Claude was "already proving what's possible with individual data exports." Both remarks come from Devan Seamans, who serves as Head of Marketing and Technology at YMCA South Australia and was quoted in Anthropic's customer case study of the organization.